**Refactoring walkthrough: separating the decision from the send in Managed Agents tool approval (Java)**

In Claude Managed Agents, a paused tool call waits until the client sends a confirmation. A first draft in Java might build that confirmation inline at every place where a call is handled, mixing two jobs: deciding, and transmitting the decision. This refactoring splits them.

*Extract the transmission.* The confirmation class is `BetaManagedAgentsUserToolConfirmationEventParams` in `com.anthropic.models.beta.sessions.events`. It travels exactly as a user message does, added with `EventSendParams.builder().addEvent(...)` and passed to `client.beta().sessions().events().send(session.id(), ...)`, a call that works while the event stream is open. Two inputs vary between calls, the tool-use ID and the verdict, which fits a `BiConsumer<String, Boolean>`:

```java
import com.anthropic.models.beta.sessions.events.BetaManagedAgentsUserToolConfirmationEventParams;
import com.anthropic.models.beta.sessions.events.EventSendParams;
import java.util.function.BiConsumer;

BiConsumer<String, Boolean> confirm = (toolUseId, allow) ->
    client.beta().sessions().events().send(session.id(), EventSendParams.builder()
        .addEvent(BetaManagedAgentsUserToolConfirmationEventParams.builder()
            .toolUseId(toolUseId)
            .result(allow
                ? BetaManagedAgentsUserToolConfirmationEventParams.Result.ALLOW
                : BetaManagedAgentsUserToolConfirmationEventParams.Result.DENY)
            .build())
        .build());
```

The value for `.toolUseId(...)` is the `id()` of the tool-use event being answered. A true `allow` maps to `Result.ALLOW`, and a false one maps to `Result.DENY`.

*Extract the decision.* What remains goes into `approve(event)`, a method that the developer authors and that yields the boolean. One application may prompt an operator, while another may apply its own rule. If the run is unattended, the method should deny the call.

*Result.* Once the stream loop has found that `call`, the tool-use event, is paused, answering it takes one line:

```java
confirm.accept(call.id(), approve(event));
```